**As an admin, can I make Claude Code ignore MCP allowlists that developers write in their own settings? Would they lose the ability to block servers too?**

Set `allowManagedMcpServersOnly` to `true` in managed settings, the only scope where this Boolean is valid. Claude Code then takes `allowedMcpServers` solely from managed settings and disregards allowlists found in user, project and local settings. At its default of `false`, allowlists from all settings scopes are merged.

Developers keep the ability to block. They can still add `deniedMcpServers` entries to their user settings, and a denied server stays blocked even if it matches an entry on the managed allowlist. The key takes away only their power to widen the set of allowed servers.